Making, using, selling, offering for sale and importing each count as a separate infringing act under 35 U.S.C. § 271, according to Anthropic's claude-for-legal ip-legal plugin. A look for blocking patents therefore has to ask where every one of those acts will take place, not only where the product is sold. If the user leaves the question unanswered, the US is assumed. That question and its default belong to the intake of the plugin's `fto-triage` skill.